Power users and champions are one of four training audiences in Anthropic's Enterprise AI Transformation Guide for Retail, alongside executive leadership, middle management and frontline teams. For this group the guide recommends deep technical training. That training covers advanced features and prompt engineering techniques for retail use cases, and it also covers serving as resources for their colleagues.